Asana partnered with Anthropic after looking for a provider of a large language model (LLM) that shared its commitment to ethics, transparency and trust while delivering cutting-edge technology. Anthropic's customer story on Asana says Anthropic's commitment to ethical AI development aligned with Asana's vision. Paige Costello, Head of Product for AI at Asana, said, "Asana and Anthropic have pursued the same goals since the beginning."